**When importing again doesn't restore a project's files**

Copying a folder by hand is the way to recover project files that a new import can't deliver in Claude Desktop on third-party (3P). Take the project's folder from the old device, place it on the new device without overwriting any folder of the same name, and add it to the receiving project. This manual route is needed in one case: the original export came from a version earlier than 6.28899.2, which can leave out project files, and the user has merged that project into another one.